**First time trying a competitor comparison in Claude Cowork. What files do I give it, and where do the results end up?**

Gather the files in one folder on your machine: your product overview doc, last quarter's positioning one-pager, and any competitor screenshots or pricing PDFs you have already collected. The competitor material is optional. Then select that folder in Cowork's chat bar so that it becomes your working folder. For example:

```text
Product / competitive / q2
  our-product-overview.docx
  positioning-one-pager-q1.pdf
  acme-pricing-apr.png          (optional)
  northwind-onboarding-01.png   (optional)
```

Results land in the same place. Claude reads its inputs from the working folder and writes the feature and positioning matrix and the gap brief back to it.